Tickets at Kwame's support desk bounce around. A complaint lands with billing, gets passed to engineering, and returns two days later because it belonged to a third group all along. Kwame has started reading every hard case himself just to assign it.

The Escalation router, an agent idea in the Agent SDK workshop (anthropics/agent-sdk-workshop), is aimed at that decision. It looks at a ticket and decides which team or person owns it.

The workshop gives this agent two tool categories, `support` and `knowledge`, and just one sub-agent, `classifier`. It is one of the ideas that work with the existing tool library, so a developer on Kwame's team can try it using the workshop's current tools alone.